**Q: Our AWS role is hooked up to Claude Tag through federated agent access, and Claude just told me it got a 403 with an AWS error message. Is the federation broken?**

The sign-in side is working. When Claude reports a 403 from an AWS or Google API and the body is the provider's own error, not a reason that begins "request blocked", the token exchange succeeded. Claude called the API with the exchanged credential, and the API itself refused the call.

The typical reasons are a role or identity that lacks the IAM permission for that action, a Google API that needs an OAuth scope of its own (such as Drive, Calendar, or Gmail), or a Google VPC Service Controls perimeter. For your AWS role, start with the permission.